Giving 125 students timely feedback was a struggle for one bioinformatics professor. Average grades rose significantly and engagement among his students soared once he put an AI digital twin of himself, a virtual teaching assistant powered by Claude, in place. Anthropic's case study recounts this example from Clemson University as a result for Praxis AI, the company that builds the professor digital twins.